**Q: Our C# MCP server sits behind a proxy. Unauthenticated clients get a 401, but it names no scope and the metadata link looks off. Bug on our side?**

Both are traits of the MCP C# SDK's built-in `401` challenge: it carries no `scope`, and behind a proxy its `resource_metadata` URL can be wrong. That URL points to the Protected Resource Metadata (PRM) document. Write the challenge yourself in `AddJwtBearer`:

```csharp
options.Events = new JwtBearerEvents
{
    OnChallenge = context =>
    {
        context.HandleResponse();
        var error = context.AuthenticateFailure is null ? "" : "error=\"invalid_token\", ";
        context.Response.StatusCode = StatusCodes.Status401Unauthorized;
        context.Response.Headers.WWWAuthenticate =
            $"Bearer {error}scope=\"mcp:tools\", resource_metadata=\"{resourceMetadataUrl}\"";
        return Task.CompletedTask;
    },
};
```

Build `resourceMetadataUrl` from the URL clients connect to: its origin, then `/.well-known/oauth-protected-resource`, then its path. The handler adds `error="invalid_token"` only when authentication failed.